**Twenty-two tools for media assets in Claude**

Twenty-two is the number of tools shown on a Claude marketplace listing for handling images and videos. The list opens with `upload-asset` and ends with `visual-search-assets`. Across all 22 it spans asset upload, download, editing and deletion, listing, folders, relations between assets, search and usage details. These tools belong to the Cloudinary connector, whose page is claude.com/marketplace/plugins/cloudinary-connector.